An AI teammate, Asana's term for one of its AI agents, works in the open when it is assigned a task: everyone can see that an agent is doing the work and what it does. The agent posts its activity, including its research plan and the steps it took. Everyone with access to the task can read what it did, comment, and steer it toward the result they want.